A legal operations analyst with no programming background wants Claude to follow her department's memo procedure, and she assumes that she will need a developer. For a simple case she will not. Firms can build their own skills, the reusable workflows that teach Claude a repeatable task, and simple skills are written in Markdown with no code. More advanced ones can include executable scripts. Either kind is uploaded in Claude.ai settings, Claude Code, or the API. Before writing anything, she can check whether an existing skill covers part of the job, because Anthropic has pre-built skills for PDF, Word, Excel and PowerPoint creation. Her own skill would then hold what is particular to her department's memos.